**Shared billing accounts as a cause of mismatched Analytics totals**

Several Claude for Government organizations can share one billing account, and that is one reason a spend figure on the Analytics page may not match the beta Analytics API. A key from the organization admin portal reads only its own organization. One view on the page, however, pools spend from every organization on the billing account and excludes only the deactivated ones. That view is the **Credit burndown** chart, and its CSV file pools spend in the same manner.